**First week with this API. I know people tag their sessions, but my script prints an empty tag value for each row it reads. What did I get wrong?**

When no row at all has a `tags.claude_apps` value (the chat and session tags) in the Usage and Cost Analytics API, a beta that uses the header `analytics-usage-cost-2026-08-24`, check three things:

1. **The request:** it has to group by `tags.claude_apps[<key>]`, with your tag key in place of `<key>`.
2. **Your script:** it has to read the value from `claude_apps`, spelling the tag key the way it's stored.
3. **The tag:** it has to be allowed on chats and sessions.

After those are fixed, some rows can still have no value, which is expected.